The team behind a household budgeting app, built on `claude-sonnet-5`, is sketching a "how we got this number" drawer that fills in beside each streamed answer. They need to know what reasoning text they will actually receive.

In the Claude Messages API, the thinking display setting controls the text inside streamed `thinking_delta` events. The value `"omitted"` produces no text, and it is the default on Claude 4.7 and later models and on Claude Mythos Preview. Left at the default, the drawer would stay blank on `claude-sonnet-5`.

Choosing `"summarized"` delivers a summary of Claude's reasoning, which suits the drawer. Timing varies: depending on the model, the summary either streams while Claude thinks or arrives after the reasoning ends. The layout should work in both cases and should not rely on text appearing during the wait.